**Q: Small files in full, big files summarized. Can that be one script?**

Hey all. I expose three tools: file metadata, a full read, and a summary read. Could Claude look at the size first and then choose the right reader by itself?

**A:** Yes, through programmatic tool calling, the Claude API feature in which Claude calls your tools from Python running in the code execution container (tool version `code_execution_20260120` or later). A model such as `claude-opus-5-6` can branch on an earlier result:

```python
path = "/tmp/example.txt"
file_info = json.loads(await get_file_info({"path": path}))
if file_info["size"] < 10000:
    content = await read_full_file({"path": path})
else:
    content = await read_file_summary({"path": path})
print(content)
```

Tool results reach the code as strings, which is why `json.loads` parses the metadata. A size below 10000 triggers `read_full_file`, and any other size triggers `read_file_summary`.